A reviewer reading a pull request notices that a new route passes an identifier from the browser straight to the backend. The author argues that the app only lists its own chats, so the value is safe. The project is a fork of the assistant-ui × Claude Managed Agents quickstart in anthropics/claude-quickstarts, and that quickstart takes the opposite view: a session ID sent by the browser is untrusted.

Two facts explain why. The ID becomes an API path parameter, and the server's Anthropic credentials can see every session in the workspace, including sessions that belong to other agents. What the sidebar displays does not narrow what those credentials can reach. The quickstart therefore sends every session-touching route through `ownedSession()` in `lib/owned-session.ts`, and its setup guide states the rule as "Never trust a conversation ID."